`{**client.open_telemetry, "conversation_id": "conv_42"}` is the value that gives a single Claude API call its own OpenTelemetry conversation ID in the Anthropic Python SDK. It is passed to `with_options()`, which returns a copy of the client, and the request is sent from that copy. The `**client.open_telemetry` part is required for keeping the client's current settings, because `with_options()` replaces the whole `open_telemetry` option.

```python
message = client.with_options(
    open_telemetry={**client.open_telemetry, "conversation_id": "conv_42"}
).messages.create(
    model="claude-opus-5-6",
    max_tokens=1024,
    messages=[{"role": "user", "content": "Hello, Claude"}],
)
```